**I set `disableDirectMcpSkills` to `false` for our Bedrock users, yet Claude Code still loads no MCP skills. We send traffic through an internal proxy using `ANTHROPIC_BEDROCK_BASE_URL`. Could that matter?**

That proxy keeps them off. On a cloud provider, MCP skills (skills served by MCP servers) require Claude Code to connect to the cloud provider's own endpoint. They stay off when `ANTHROPIC_BEDROCK_BASE_URL` or a similar variable points at a proxy or LLM gateway, and they also stay off when Claude Code connects through a Claude apps gateway.

To use the skills, connect Claude Code to the Amazon Bedrock endpoint instead of the proxy. Developers still need Claude Code v2.1.347 or later along with a supported model and session type.